An IAM role named plainly `anthropic-efs-ingest` in your Terraform outputs lacks the 20 digest characters that current Enterprise Frontier Safeguards (EFS) role names carry. Running Anthropic's current S3 setup in that directory would remove such roles and cut Anthropic off from the bucket; the right move is to keep them and contact Anthropic. A completed setup is also hands-off: its roles, their policies, the key's policy and the bucket's policy and configuration stay unedited, with setting `review_expiry_days` as the one exception. Both rules apply to `customer-bucket-setup.tf`.